`enabled()` on `BetaManagedAgentsSessionAsyncToolsParams` returns the value that `.async_tools(...)` takes to enable async tools in a Claude Managed Agents (beta) session. The Anthropic Rust SDK places this setting on `SessionCreateParams`, after `.build()`, so it travels with the request that creates the session.

```rust
use anthropic::types::beta::sessions::{
    BetaManagedAgentsSessionAsyncToolsParams, SessionCreateParams,
};

let params = SessionCreateParams::builder()
    .agent(&agent_id)
    .environment_id(&environment_id)
    .build()
    .async_tools(BetaManagedAgentsSessionAsyncToolsParams::enabled());
let session = client.beta().sessions().create(params).await?;
```